Three fast tests can be run on a Zoom Video SDK Android integration before deep debugging. One is a single successful end-to-end pass through token issuance and the join flow. Another is seeing audio/video publish-subscribe operations finish with the callbacks that were expected. The third is leaving and rejoining with no listener or stream state leaked. The Video SDK Android 5-Minute Preflight Runbook, in the partner-built Zoom plugin of Anthropic's `anthropics/knowledge-work-plugins` repository, calls these its quick probes.